Where should a first-party Claude API team begin if it wants its workloads authenticated and billed through AWS? It begins by signing up in the AWS Console, which yields the new organization. Next it rebuilds access and configuration there, then edits the application integration, and finally moves traffic at whatever pace suits it. Taken together, these steps are a cutover to a new Claude Platform on AWS organization. A Claude Enterprise organization on claude.ai is a different case, because its account and migration behavior differ from this path.